**Q: I'm writing up an inventory of our plugins. I counted seven skills in the Dazzer one. Did I get that right?**

Yes, seven is correct. The Dazzer plugin, which is listed in the Claude plugin marketplace and provides a memory that you and your team's AI tools read from and save to, includes these skills:

- capturing-what-settles
- checking-before-answering
- handing-over-documents
- keeping-your-place
- saving-and-correcting
- talking-with-the-person
- using-dazzer

The skills are the form in which the plugin adds Dazzer's rules for using the memory. For a complete inventory, note that the plugin also includes a connection named Dazzer, which connects to graph.dazzer.io.